**Q: Which MCP methods can be paginated? Just resources?**

Resources are only part of it. Four Model Context Protocol (MCP) operations support pagination:

- `resources/list` lists available resources.
- `resources/templates/list` lists resource templates.
- `prompts/list` lists available prompts.
- `tools/list` lists available tools.

All four follow the same cursor-based model. The server returns a page of results and includes `nextCursor`, an opaque string token, if more results exist, and the client sends that token back as `cursor` to continue. A client that paginates only `resources/list` could miss tools, prompts or templates that a server returns on later pages.